Claude in PowerPoint brings Claude into the PowerPoint sidebar. It reads a presentation's existing layouts, fonts, and masters before creating new work in-line. From there it can build decks from client templates, make targeted edits to existing slides, and generate a first-pass presentation from scratch. Anthropic launched it on February 5, 2026 as a research preview in beta.